**Briefing: Two Claude Agent SDK Coding Projects in Claude Quickstarts**

**Context.** Claude Quickstarts (anthropics/claude-quickstarts on GitHub) gathers projects that give developers a fast start on Claude API applications, each one a base to extend and adapt. Two of them use the Claude Agent SDK for software work, and both divide that work among more than one agent.

**Autonomous Coding Agent.** This project writes software. It demonstrates a two-agent pattern made of an initializer and a coding agent, an arrangement that can build complete applications across multiple sessions. Git and a feature list persist the progress, and the agent works through that list incrementally.

**Pull Request Review Crew.** This project reviews software. A crew of agents looks at each pull request, and the review is split into four steps: find, prove, fix and review. Each step has its own agent and prompt.

The agents do not have the final say. Plain code decides what stands, under two rules:

1. Every finding needs a failing test, and the crew's code runs that test.
2. Every fix must pass the test.

**What the crew delivers.** It rates the risk of each change and leaves one comment containing its fixes. It runs in GitHub Actions or from the command line.

**How the two differ.** The Autonomous Coding Agent divides its work between two agents and carries it forward over many sessions. The Pull Request Review Crew divides review into steps and accepts a finding or fix according to a test result.